**Rotating a Managed Agents vault credential after a token refresh (Java)**

When an MCP server token has been refreshed, the credential stored in the Claude Managed Agents vault (the object holding MCP credentials) can be rotated to the new values. Two IDs are needed, and the Anthropic Java SDK puts them in different places. The vault's ID goes into the `CredentialUpdateParams` builder, and the credential's ID is the first argument of the beta `update` method. Adding a credential with `create` places `vault.id()` first instead.

```java
// newAuth is a built BetaManagedAgentsMcpOAuthUpdateParams
var params = CredentialUpdateParams.builder()
    .vaultId(vault.id())
    .auth(newAuth)
    .build();

client.beta().vaults().credentials().update(credential.id(), params);
```